# Git-like entries that Claude Code cleans up after a sandboxed command

With Bash sandboxing on, Claude Code runs Claude's shell commands in a sandbox that limits where they can write and which hosts they can reach. One side effect appears after a sandboxed command ends. Entries named `HEAD`, `objects`, or `refs` can make a folder look like a bare git repository, and Claude Code can rename or delete a new entry with one of those names. An entry that you created yourself is not exempt. A new `.git` file or an empty `.git` folder can also be deleted.

The recovery depends on the kind of entry.

**Files, links, and empty folders** can be deleted. Close the Claude Code sessions in the folder that held the entry, and then create the entry again. The same fix applies to a deleted `.git` file or empty `.git` folder.

**An `objects` or `refs` folder with contents** can be renamed to `<name>.claude-sandbox-quarantine-<hex>`, and its contents stay intact. Restoring it takes three steps:

1. Close Claude Code sessions in the parent folder.
2. Move the `HEAD` file or symlink out of the parent folder.
3. Rename the quarantined folder to `<name>`, its original name.

A new `objects` or `refs` folder can also be protected in advance. Two conditions apply together: no `HEAD` file or symlink sits beside the folder when you start Claude Code sessions, and the folder has something in it.